The same payload can pass on one first-party Claude API endpoint and fail on another. At 100 MB, a request exceeds the 32 MB allowed by the beta Sessions, Agents, and Environments APIs, yet it fits within the 128 MB for Messages and Token Counting, the 256 MB for the Message Batches API, and the 500 MB for the Files API. When a request goes past the maximum for its endpoint, the API responds with status 413, and the error is named `request_too_large`.